Omar operates a runner on a shared Linux box where the runner's user has tool servers registered for other work. He wants sessions to start without those servers, and he also wonders whether that user's project history ends up in sessions.

In a Claude Code self-hosted environment (public beta, Team and Enterprise plans), the runner snapshots the host's config once at startup. From the host's `.claude.json`, which lives next to `~/.claude/` rather than inside it, the snapshot captures the `mcpServers` key. Only that key is seeded into each session's isolated config. Account state and project history are dropped.

To stop the seeding, Omar sets `SELF_HOSTED_RUNNER_HOST_CONFIG_DIR`. With that variable set, the runner reads `.claude.json` from the named directory instead, so pointing it at an empty directory disables MCP seeding too. Other MCP sources, such as a repository's `.mcp.json`, are separate from this seeding.